When Claude Desktop users are asked to sign in to Claude for Government more often than the agency intends, their sessions are ending. An open app window alone won't prevent that, because a session still closes after a configured stretch of inactivity. It also closes on reaching an upper limit on its length, where one has been set, or on a sign-out by the user or an administrator. Ask a tenant administrator or organization owner to look at two entries on the Config page: **Session idle timeout** for inactivity and **Maximum session length** for the limit.